The errors already in force for `limited` cloud sandboxes in Claude Managed Agents (beta) cover three kinds of Claude API call, and only these apply before December 14, 2026. Creating or updating an `mcp_oauth` vault credential with a `refresh` block (`Refresh` in C# and Go) returns 403. Validating an `mcp_oauth` vault credential returns 400 with the session's organization's key, and 400 or 403 with another organization's key. Creating, updating or deleting memory stores or memories, archiving a memory store, or redacting a memory version returns 403. All three fail with any organization's key.